Mismatch 1 in the Optimization Function Selection reference, part of the scientific-problem-selection skill in Anthropic's bio-research plugin, is basic science evaluated as technology. A scientist is doing fundamental biology, but reviewers ask "How widely will this be used?" That question applies technology metrics to basic science. The recommended solution is to frame the work explicitly as basic science and lead with: "This updates our understanding of [fundamental process], which is conserved across [many systems]."